**What remains when plant clocks cannot be aligned**

Clustering of defects by material lot does not rely on timestamps, so it can still be reported when the clocks of different plant systems cannot be shown to agree. Correlation across those systems is different: without verified alignment, Claude is told to refuse it and to say which findings hold anyway. Verification has two parts, namely taking each source's clock and measured skew from the `## Plant context` block instead of assuming them, and checking the result on an event that two sources both recorded. These rules belong to root-cause-capa, a skill in Anthropic's Claude for Manufacturing plugin.